`res.JSON.ExtraFields`, where `res` is any response struct in the Anthropic Go SDK, collects the properties of the JSON response that the struct doesn't specify. It is part of the `JSON` metadata struct and has the type `map[string]respjson.Field`, keyed by property name. Index it with the name and call `.Raw()` on the entry to get the raw JSON value. The map is useful for reading data from Claude API features that are not yet present in the SDK.

```go
body := res.JSON.ExtraFields["my_unexpected_field"].Raw()
fmt.Println(body)
```